One helper function in a greenhouse controller stamps `strict: true` on every schema it builds, both for the daily JSON report and for the function that opens vents. The developer assumes the flag means the same thing in both spots when testing Claude with the OpenAI SDK.

Anthropic's OpenAI SDK compatibility layer treats them differently. On `response_format`, the flag is mandatory: only `json_schema` with `strict: true` is accepted, and other values return a 400 error. On `tools[n].function` or the older `functions[n]`, `strict` is ignored, so the vent function's arguments are not guaranteed to follow the supplied schema. The controller should check those arguments itself during the trial. For strict schema validation of tools, the route is structured outputs on the native Claude API.